pwc-mcp is a component of the Papers with Code plugin in the Claude marketplace. It provides Papers With Code MCP tools that cover several kinds of research work: searching and reading AI/ML papers, discovering recent and trending research, and finding related work and paper lineage. Its tools also handle browsing tasks, methods, conferences and organizations. The plugin's other component, Paperswithcode, connects to paperswithcode.co.